Priya manages a regional sales team and keeps losing track of Slack. After a day of customer visits she faces long threads, channels she never opened, and a nagging sense that somebody is blocked until she answers. She wants a quick way to get current without scrolling for an hour.

Claude Tag fits this need, because it summarizes Slack threads and channels on demand. Its catch-up use case covers three kinds of help: one-off recaps when she has fallen behind, a scheduled morning rollup of open threads, and a view of what is waiting on her. She can start with a single message in any channel Claude is in:

```text
@Claude catch me up on this channel since Monday.
```

If the need repeats every day, she can word the message as a schedule so the summary arrives each morning.